**Someone mentioned a Claude Academy piece about Slack and AI agents. What's it called, and who's in it?**

The title is "Turning conversation into knowledge: how Slack builds human-agent teams." It is a conversation with Jaime DeLanghe, Chief Product Officer at Slack. The piece belongs to Claude Academy's collection "Building effective human-agent teams," under the heading "Insights from companies building human-agent teams." Don't confuse it with "Hand Claude Tag your first task," another resource in that collection involving Slack. That one explains how to send Claude Tag a first message in a Slack channel, while the DeLanghe conversation is about how Slack, the company, builds human-agent teams.